**Q: If cma-dispatcher restarts mid-session, does it wipe all the SandboxClaims and start over?**

It keeps the claims of live sessions. After its `work/stats` startup check, `cma-dispatcher serve` lists every SandboxClaim labeled `anthropic.com/session-id` and deletes those whose Claude Managed Agents session the API reports terminated or missing. Each remaining claim is picked up where the previous process left it. Only the pod that received the claim's last recorded handoff can be running the session's work. If that pod's worker has exited, the sandbox is suspended, and if it is still running, the pod is watched. Any other claim, such as one whose pod is gone or one with no recorded handoff, is watched as awaiting the session's next pod. This recovery runs once per process, so reads are retried and a failed suspend keeps the watch.